**What Reciprocal Rank Fusion produces**

Reciprocal Rank Fusion (RRF) builds one unified ranking out of the results of several search systems. As presented in Claude Academy's "Claude with Amazon Bedrock" course for hybrid retrieval-augmented generation (RAG), it considers how well each document ranks across all the systems, such as vector search and BM25, rather than depending on any single scoring method. Every text chunk receives an RRF score, and a higher score means a more relevant chunk. Sorting the chunks by that score, highest first, gives the final ranking.